"Code Reviewer" is the `name` of an example agent created with cURL through `POST /v1/agents` in Claude Managed Agents (beta `managed-agents-2026-04-01`). Its first three top-level fields read:

```json
"name": "Code Reviewer",
"model": "claude-opus-5-6",
"system": "You are a senior code reviewer. Be thorough and constructive."
```

The fourth field, `tools`, is an array of two entries. One is the `agent_toolset_20260401` toolset, with `web_fetch` and `web_search` disabled. The other is `run_linter`, a tool of type `custom` described as "Run the project linter on a file".